**Does eager mode run my tools in parallel?**

*I turned on `run_tools_eagerly=True` with `stream=True` in the Anthropic Python SDK tool runner, expecting concurrent calls while text keeps arriving. Instead my stream pauses during slow tools.*

Eager mode in `client.beta.messages.tool_runner()` changes when tools start, and it does not make them concurrent. Each tool runs as soon as the model finishes writing its call, instead of waiting for your loop body for that reply to end.

The calls still run one at a time, in the order the model has moved on from them. Reading the stream also waits while a call runs, which explains the pauses you see: your `for event in stream:` loop gets its next event only after the running tool has finished.